Vetting the Kubernetes resources that MCP Tunnels (private beta) will create does not take a real Tunnels API token. Rendering fails to proceed without some value for `api.token`, but no API call is made, so the word `placeholder` is enough. With a configured `values.yaml` in hand, an administrator writes the manifests to `rendered.yaml` for review ahead of the install by running `helm template`:

```shell
helm template mcp-tunnel \
oci://us-docker.pkg.dev/anthropic-public-registry/charts/mcp-tunnel \
--version 0.1.0 \
-n mcp-tunnel \
-f values.yaml \
--set api.token=placeholder > rendered.yaml
```